**Halfway through a task my agent stopped and the self-hosted Claude Managed Agents console flipped the session to Idle. Did it give up?**

It may be waiting on you. In the console on a self-hosted Claude Managed Agents server, a session's badge reads **Idle** while a tool call waits for your decision. Look through the session's page for a tool call card with two buttons, **Approve** and **Deny**, and click whichever fits.

The session's page updates as the agent works, so that card appears there when a tool call needs you, and the agent's progress shows up on the same page.